Anthropic's Code Modernization Playbook assigns weeks 3-4 of its example timeline to deploying Claude Code, an agentic coding tool, on legacy code. AI agents read through legacy programs, extracting business logic and documenting hidden dependencies. The phase also covers generating initial code translations to Java or Python, creating data flow diagrams and identifying technical debt patterns. Teams build a proof of concept that modernizes a critical subroutine or calculation routine and shows side-by-side execution with identical outputs. The playbook says this phase reveals complexities such as implicit precision handling and undocumented business rules.